**Briefing: the core principles and the structure of an Anthropic Cookbook**

The cookbook-audit skill in the anthropics/claude-cookbooks repository lists seven core principles and a set of concrete requirements for notebooks. Several principles have a visible counterpart in those requirements.

*Problem-first framing* puts the problem and value ahead of the machinery. A required introduction opens with a 1-2 sentence problem hook and 1-2 sentences on why it matters. The skill rejects "We will build a research agent..." as a lead and favors "Your team spends hours triaging CI failures...".

*Learning contracts* state objectives upfront and return to them in the conclusion. The introduction carries 2-4 bullets after "By the end of this cookbook, you'll be able to...", written with action verbs (Build, Implement, Deploy), specific capabilities, and context or constraints.

*Practical focus* means specific tasks done with working code. Main content proceeds by logical steps or phases, each with a clear header, explanation before and after its code examples, and expected outputs where relevant.

*Agency-building* explains why as well as how, and *critical thinking* has users question outputs, recognize limitations and make informed choices. Optional understanding callouts cover why something works, when to use it and its limitations.

*Transferable knowledge* concerns patterns and principles that apply beyond the example. An introduction may add one optional sentence on broader applications.

*Builder's perspective* means writing from the user's point of view. The voice guidelines ask for an educational, agency-building tone that is professional but approachable and respects the user's intelligence and time, with "you" or "we" used consistently in a notebook.